`aws-external-anthropic:ListComplianceActivities` must be granted to the IAM principal that requests the Compliance API Activity Feed on Claude Platform on AWS. That feed contains the `anthropic_access` events through which Access Transparency reports views of your data by someone at Anthropic. On this platform you sign every request with your AWS credentials, and a Compliance API key plays no part.